A photo studio's file-organizing agent has kept notes for a year. They include "never retry" from an outage that ended long ago and "never delete files," and some entries were written by the model itself. The developer plans to move it to Claude Fable 5.2.

Memory files, notes, and instruction files collect cautions over time, and they should be cleaned before the migration. Cautions whose reason no longer holds get deleted, which removes the retry note. Absolute rules get rewritten with their scope and reason, because Claude Fable 5.2 treats an instruction containing "never" as absolute. If the model should keep responsibility for deletions, the rule can read:

```text
ask for approval before deleting files
```

If a system is already stuck, restarting it with trimmed memory and notes is an option to consider. The studio keeps its own confirmation step for risky or irreversible actions.